**How the compliance key is sent when fetching a project document**

*Question:* I've used the Claude API for years and always put my key in `x-api-key`. For the Compliance API's Get project document content call, where does the key go in Anthropic's example?

*Answer:* The example request for `GET /v1/compliance/apps/projects/documents/{document_id}` passes the compliance API key as a bearer token in the `Authorization` header:

```bash
curl https://api.anthropic.com/v1/compliance/apps/projects/documents/$DOCUMENT_ID \
    -H 'anthropic-version: 2026-10-21' \
    -H "Authorization: Bearer $ANTHROPIC_COMPLIANCE_API_KEY"
```

Here `$ANTHROPIC_COMPLIANCE_API_KEY` is an environment variable holding your compliance key. The `x-api-key` header you are used to is listed for this endpoint as optional, and the example does not use it.